# How to give a Claude Console workspace access to an Anthropic program

A program is something Anthropic issues to an organization after approving its application, for example the Cyber Verification Program. These steps make an issued program active for one workspace in the Claude Console.

## Before starting

Two conditions have to be true.

- The organization already has a grant. A grant shows up only after Anthropic has issued one to the organization.
- You hold the organization Admin role in the Console. No other role can view or manage grants.

## Steps

1. Sign in to the Claude Console as an organization Admin and go to **Organization settings > Programs**. Read the program's card, which states whether the program applies automatically or needs workspaces assigned.
2. Select the program to open its page and find the **Workspaces** table, which lists the status of each workspace. When a workspace is marked with an issue, it has a requirement that it does not meet yet.
3. Hover over the issue to learn which requirement is unmet.
4. Open the workspace itself, select "Manage," then "Programs," and look at the **Qualifications** panel.
5. Fix the requirement that is not met, then select "Rerun."
6. Confirm that the program shows **Active** for the workspace.

The procedure uses two different places in the Console. Steps 1 to 3 happen in the organization's settings and give an overview across workspaces. Steps 4 to 6 happen inside a single workspace, and they are repeated for each further workspace that is marked with an issue and should have access.